# Code review: a Claude Code plugin and its automation

The comments below refer to behavior that Claude Code 2.1.281 introduced on September 23, 2026.

**1. Shell-form hook command**

```bash
${CLAUDE_PLUGIN_ROOT}/scripts/check.sh
```

The variable is unquoted, so the command breaks when the plugin path has spaces. Version 2.1.281 gave `claude plugin validate` a warning for this, and a failing plugin hook's error began naming the plugin. Suggested fix:

```bash
"${CLAUDE_PLUGIN_ROOT}/scripts/check.sh"
```

**2. Agent definitions passed inline**

The script pastes its agent JSON directly after `--agents`. That form remained valid, but the release also let the flag take the path to a JSON file when `-p` is used:

```bash
claude -p --agents ./agents.json
```

One agent carries placeholder text in `prompt`. It can go, because the same release allowed an empty `prompt`.

**3. Cleanup command that Claude is told to run**

```bash
rm -rf $PREFIX/usr
```

This target is a shell variable followed by a top-level directory name, a pattern that the dangerous-rm check learned to flag in 2.1.281. The check also started flagging removals at a variable derived from the working directory and at a backslash-only target, so avoid rewriting the line into either shape.

**4. Usage notes that name a synced skill**

The notes tell readers to look for `anthropic-skills:<name>` in the `/` menu. The release switched the `/` menu, `/skills`, `/context` and the `/plugin` Installed list to the short name for skills synced from claude.ai, provided no other command uses that short name. Mention both forms.